**What the advisor tool's `max_tokens` counts**

`max_tokens` in an `advisor_20260301` tool definition (the beta advisor tool in the Claude Messages API) measures the advisor model's total output for a call. Thinking tokens and the text of the advice count toward the same number. The limit resets with every consult that the executor model makes: with a value of 2048, a first call may use up to 2048 tokens and a second call in the same request may use up to 2048 again. The calls do not draw from one shared pool.